After editing an agent's `system` prompt, the first run that follows is a good moment to see what plan the agent now writes. Two symptoms call for the same look: a phase that is open with no thread being created, and outcomes that change between runs. In Claude Managed Agents (beta) the thing to examine in all three cases is the run's dynamic workflow. The API does not return it, so the agent is asked to print its own copy, at the cost of one paid turn.